**Q: I'm curious how many of our self-hosted Claude Code sessions come from the web versus phones versus schedules. Is that visible on the runner?**

Yes, with Claude Code v2.1.229 or later. In self-hosted environments (public beta on Team and Enterprise plans), `CLAUDE_RUNNER_CLIENT_PLATFORM` names the client surface that created the session, such as `web_claude_ai`, `desktop_app`, `ios`, `claude_code_cli`, or `scheduled_trigger`. Anthropic records it once at session creation, so your wrapper script and every lifecycle hook see the same value.

Adoption analytics and labelling are the only intended uses; never treat the value as an authorization signal. The variable is unset when a session has no recorded or recognized surface, so your counting needs to handle that case.